**New to the Anthropic Ruby gem. Can I just add `betas: [...]` to my existing `client.messages.create` call to try a beta feature?**

No. In the Anthropic Ruby SDK, `betas:` is only valid on `client.beta` methods. The non-beta path, which includes `client.messages.create`, doesn't take it. To use a Claude API beta feature, move the call to its beta counterpart, `client.beta.messages.create`, and list the beta name there. This example enables the task budgets beta:

```ruby
response = client.beta.messages.create(
  model: :"claude-opus-5-6",
  max_tokens: 16000,
  output_config: { task_budget: { type: :tokens, total: 64_000 } },
  tools: [...],
  messages: [...],
  betas: ["task-budgets-2026-03-13"]
)
```

The value of `betas:` is an array of strings.